# True or false: assumptions carried over from Claude Haiku 4.5 to Claude Haiku 5.5

**"A leftover `budget_tokens` setting is harmless."** False. `budget_tokens` belongs to manual extended thinking, which produces an error on Claude Haiku 5.5. The request has to use adaptive thinking, in which the model determines when and how much to think.

**"Sampling parameters can stay in the request."** False. `temperature`, `top_p` and `top_k` can trigger an error on Claude Haiku 5.5. This is a breaking change from Claude Haiku 4.5, and the remedy is to leave all three out.

**"The browser use tool forces a rewrite of current integrations."** False. The tool is a capability that Claude Haiku 5.5 adds over Claude Haiku 4.5, and existing code needs no change on its account.

**"Context awareness tags are still injected."** False for Claude Haiku 5.5, where that behavior changed from Claude Haiku 4.5. A developer who wants the model to have an explicit budget during an agentic loop should use task budgets, which are in beta.

**"A saved conversation can be replayed from any account."** False when it includes thinking blocks, the content blocks tied to the model's reasoning. Those produced by Claude Haiku 5.5 work in the account that generated them and in accounts linked to it, and nowhere else. Stored conversations should go back through the account that produced them.

**"Teams with one account can ignore the account rule."** True. The restriction matters only to those who store Claude Haiku 5.5 conversations and replay them through a different account.